**Keeping a client in step with Zoom's MCP tools**

Tools can be added to or removed from the Zoom MCP server, and a client should not have a fixed tool count written into its logic. That advice comes from the zoom-mcp skill of the partner-built Zoom plugin for Claude. To learn which tools exist at present, what they are called, how they are described and which parameter schemas they accept, the skill sends clients to the response of the Model Context Protocol's `tools/list` call.